**When deleting External Storage works, what comes back? I want to write a check for success.**

A successful call to the Claude API's beta Delete External Storage endpoint (`DELETE /v1/organizations/external_storage/{external_storage_id}`) returns HTTP 200 with a `BetaDeletedExternalStorage` object. It has three fields: `type`, which is always `"external_storage_deleted"`, plus `external_storage_id` and `id`. A typical body:

```json
{
  "id": "estrg_01SDCCSbTxrXDpWc1phhtcfK",
  "external_storage_id": "estrg_01SDCCSbTxrXDpWc1phhtcfK",
  "type": "external_storage_deleted"
}
```

For your check, confirm the 200 status and the `type` value, then read `external_storage_id` to see which storage was deleted. The `id` field is deprecated and simply repeats that same value.